**Q: I'm wary of accuracy numbers from vendors. Reversia cites 99%, but who checked it, and how?**

The figure comes from audits by human translators. Reversia, which translates Shopify stores with Claude, validates its output by having independent native-speaking translation professionals audit batches of merchant content across multiple language pairs. Anthropic's case study on Reversia says that across those audits, accuracy has consistently landed at 99%.

It is Reversia's reported result, and it rests on audited batches of content. At the time of the case study, the company ran Claude Sonnet 4.6 as its primary translation model and Claude Haiku 4.5 as a secondary quality check on all translated content before publication.